**I'm hooking my app up to GitHub through MCP. Which component ends up hitting the GitHub API: my server, the MCP client, or something else?**

The MCP server does. In a Model Context Protocol (MCP) integration with an external service such as GitHub, the MCP client inside your server sends a `CallToolRequest`, a message asking for a specific tool to be run, to the MCP server. The MCP server then makes the actual GitHub API call. GitHub responds with its data, such as repository information, and that response travels back through the MCP server to the MCP client as a `CallToolResult`, the message that carries the tool's results.